Ingrid, an owner of her university department's Claude organization, wants a spreadsheet of every design project and its author so she can chase people before the old site closes. She can't find such a list anywhere.

Organization owners can't see everyone's projects or who owns them in standalone Claude Design, and the results of a move don't reveal this either. In those results, work Ingrid can't open shows as "Private," and project rows don't name an owner.

"Move everything," the organization-wide move to Claude, still moves private work. Downloads are different: they don't include other people's private projects. To reach everyone, Ingrid sends a message asking people to check their own projects in the standalone version before it closes on December 14, 2026.